**We use Microsoft Entra ID, and signing in to our managed MCP server from Claude Desktop ends in `AADSTS9010010`. What is Entra objecting to?**

Entra is rejecting the OAuth `resource` parameter. Claude Desktop fills that parameter with the URL that the MCP server publishes about itself, and Microsoft Entra ID refuses a `resource` unless it is an Application ID URI of the API whose scopes are requested. The error can appear in the browser or in `main.log`. There are two ways to fix it. You can register the server's published URL as an Application ID URI in Microsoft Entra ID, or you can set **Omit resource parameter** to **On** in the server's entry.